`message[:role]` is `nil` for a message instance built with `.new` in v2 of the Claude API Ruby SDK (API version `2026-10-21`). The `:role` key is also missing from that instance's `to_h`. The role is still available from the method `message.role`, so lookups by key should be rewritten:

```ruby
# Before
roles = typed.map { _1[:role] }

# After
roles = typed.map(&:role)
```